Closing stdin on a `claude -p` run started with `--input-format stream-json`, or ending the streaming input of an Agent SDK application, cuts off a Claude Code mod that still has calls to make. The run is finishing and accepts nothing further, so those calls are refused with `the host has ended its input`. Repeating them produces the identical reason, and the mod should stop trying. Prevention lies with whoever launches the run: leave the input open until the mod is done calling.